`client.user_profiles.action_urls.create(user_profile_id, **params)` is the Anthropic Python SDK method that creates an action URL for a particular user profile. It takes the profile's ID as its first argument, followed by the request parameters. The method sends POST /v1/user_profiles/{user_profile_id}/action_urls and returns a `UserProfileActionURL`. In the example, `client` is the SDK client and `params` is a dictionary of request parameters.

```python
action_url = client.user_profiles.action_urls.create(user_profile_id, **params)
```